**Troubleshooting: a sub-agent runs but has nothing to work with**

*Applies to:* Python breakout exercises in Anthropic's Agent SDK workshop (`anthropics/agent-sdk-workshop`).

**Symptom.** An incident response agent enables `procedure_runner`, the sub-agent that walks through checklists step by step. The runner prints a warning, and the sub-agent starts but has no tools to use. The breakout's `config.py` contains:

```python
TOOL_CATEGORIES = ["knowledge"]
SUBAGENTS = ["procedure_runner"]
```

**Cause.** Tools and sub-agents are enabled through separate lists: `TOOL_CATEGORIES` picks from `_shared/tool_library.py`, and `SUBAGENTS` picks from `_shared/subagent_library.py`. Some sub-agents depend on a tool category. When that category is missing, the sub-agent is not blocked. It still runs with nothing to work with, and the runner warns when it detects the mismatch.

**Fix.** `procedure_runner` requires `ops`, the category meant for SRE and incident response:

```python
TOOL_CATEGORIES = ["knowledge", "ops"]
SUBAGENTS = ["procedure_runner"]
```

Enabling `ops` adds `get_service_status`, `query_metrics`, `get_recent_alerts`, `search_runbooks` and `read_runbook`, which read `services.json`, `alerts.json` and `runbooks.json`.

**Same problem, other sub-agents.** `verifier` requires `knowledge`, and `researcher` requires `knowledge` at minimum. The `summarizer`, `classifier` and `writer` sub-agents require no category, so this mismatch does not arise for them.

**Confirming the fix.** Keep `VERBOSITY` at its default of `"verbose"`, which shows tool calls. The `"normal"` setting hides them, leaving less to inspect while debugging. If a long procedure ends early, check `MAX_TURNS` as well: it is a safety cap on the agentic loop, and its default is `30`.